Marcus has an Anthropic API key and a folder of product manuals for an electronics shop. He wants to turn each passage into numbers that capture its meaning so that customers can search by topic, and he has spent an afternoon looking for the Claude API call that does it.

What he needs is embedding generation, and Anthropic doesn't currently provide it. An embedding is a list of numbers that represents the meaning of some text, and it powers semantic search in a RAG (retrieval-augmented generation) pipeline. The Claude Academy course "Building with the Claude API" recommends VoyageAI as the embedding provider. Marcus signs up for a separate VoyageAI account, gets a VoyageAI API key, which is free to get started, adds it to his environment variables and installs the `voyageai` Python library to generate the embeddings.